One busy workspace can consume Claude API capacity that an organization's other workspaces need. To guard against that overuse, the organization can cap spending and request or token rates at the workspace level, using workspace spend limits and workspace rate limits (the latter can't be configured on Claude Platform on AWS). These settings add no capacity, because the organization-level limits still apply and no workspace setting increases them.